**Q: I'm new to Claude Code and keep hearing about MCP servers. Is there a terminal command for setting them up, or is it only done inside a chat session?**

There's a terminal command for it: `claude mcp`. MCP stands for Model Context Protocol, and `claude mcp` is the Claude Code CLI command for configuring MCP servers. Several tasks live under it as subcommands. For example, `claude mcp login <name>` runs a configured server's OAuth flow without opening the interactive `/mcp` panel, and `claude mcp logout <name>` clears that server's stored OAuth credentials:

```bash
claude mcp login sentry
claude mcp logout sentry
```